**Which fields go into an MCP prompt definition, and which can I skip?**

A prompt definition in the Model Context Protocol (MCP) specification version 2026-07-28 includes `name`, the prompt's unique identifier, and four optional fields:

- `title` is a human-readable name for display.
- `description` is a human-readable description.
- `icons` is an array of icons for user interfaces.
- `arguments` is a list of arguments for customizing the prompt.

Keep `name` and `title` apart: `name` identifies the prompt, and `title` is the label for people to read. This definition uses `name` and three of the optional fields, leaving out `icons`:

```json
{
  "name": "code_review",
  "title": "Request Code Review",
  "description": "Asks the LLM to analyze code quality and suggest improvements",
  "arguments": [
    {
      "name": "code",
      "description": "The code to review",
      "required": true
    }
  ]
}
```